**Briefing: the Smooth UX listing in the Claude marketplace**

*What it is.* Smooth UX is a plugin whose stated aim is to make a web app feel responsive. The listing closes its summary with the scope: "For React and Next.js front ends."

*Who made it.* The developer is Thinh Le. The plugin carries the Verified developer tier. In the Claude marketplace, verified plugins come from developers whose identity Anthropic has verified, so the label is a statement about who the developer is.

*Where it is filed.* The marketplace lists Smooth UX under two categories, Engineering and Code.

*What it contains.* One skill is included, and its name is smooth-ux. According to its description, the skill makes a web app feel "responsive and alive". Every click answers with three states, which are pressed, busy and done. Predictable actions update optimistically, meaning that the interface shows the expected outcome straight away, and they revert on failure. Slow data shows content-shaped skeletons, meaning placeholders that follow the shape of the content being loaded.

*How to read the claims.* The account of what the skill does is the listing's description of the plugin, while the Verified tier records Anthropic's check of the developer's identity. A reader weighing the plugin has two separate pieces of information: what Smooth UX says it does for a React or Next.js app, and the fact that Thinh Le's identity has been verified.